`xhigh`, `high` and `medium` cover three kinds of work on Claude Opus 4.7. They are levels of effort, the token-spending control set with `output_config.effort` in the Messages API. `xhigh` is recommended for exploratory tasks such as repeated tool calling, detailed web search and knowledge-base search, and it uses meaningfully more tokens than `high`. `high` is often the best balance of quality and token efficiency. `medium` fits the average workflow that needs good results at reduced cost.